Yusuke Kaji, General Manager of AI for Business at Rakuten, watched the work he could hand to an agent grow across nearly a dozen Claude model launches, according to a July 2026 Anthropic article. He began by using Claude Code to ship production software and later built custom Claude Managed Agents for teams across the company. Kaji likened testing a new model to a "new quest," and said Rakuten prepares "stretch tasks" for each new Claude the way a good leader prepares stretch goals for their people.